**Eleven tools for food ordering in Claude**

Eleven named tools make up one food ordering integration in the Claude marketplace. Three have "cart" in their names: `create_cart`, `checkout_cart` and `get_cart_offers`. Three refer to restaurants or menus: `get_restaurants_for_keyword`, `get_restaurant_menu_by_categories` and `get_menu_items_listing`. Two refer to orders: `get_order_history` and `get_order_tracking_info`. The last three refer to the user: `get_saved_addresses_for_user`, `bind_user_number` and `bind_user_number_verify_code`. All eleven belong to the Zomato MCP server, which connects Claude to Zomato's online food ordering and delivery service.